# Self-test: four questions on Claude Managed Agents with the TypeScript SDK

The calls below are in the beta namespace of `@anthropic-ai/sdk`, and `client` is an `Anthropic` instance.

**1. You want an agent to act as a senior reviewer in every session. Which call and field carry that instruction?**

Use the `system` string of `client.beta.agents.create`. It sits at the same level as `name`, `model` and `tools`: for example, `name: "Code Reviewer"`, `model: "claude-opus-5-6"` and `system: "You are a senior code reviewer."`.

**2. How do you ask a running session to review the auth module?**

Send a `user.message` event. The first argument is the session ID, and the text is wrapped in a content block.

```typescript
await client.beta.sessions.events.send(session.id, {
  events: [
    {
      type: "user.message",
      content: [{ type: "text", text: "Review the auth module" }],
    },
  ],
});
```

**3. A colleague calls `client.beta.sessions.events.stream(session.id)` a few seconds after that send. What is the risk?**

Anything that happened in those seconds is not delivered on the stream, since a stream reports only events that occur once it is open. The fix is the stream-first pattern, in which the stream is opened before the message goes out.

**4. A job has to read websites that nobody can name beforehand, and its environment uses `limited` networking, where web tools reach only the hosts in `allowed_hosts`. What is the alternative, and what does it cost?**

The other networking mode is `unrestricted`. It opens full egress for the whole sandbox, so the change affects more than `web_search` and `web_fetch`. Present it to the user with that warning and let them decide. If they accept, secrets and sensitive files must stay out of that sandbox.